A change to the Model Context Protocol (MCP) itself travels through the SEP proposal process and whichever Working Group produces the affected part of the specification. A SEP can also target a governance process instead of the protocol, and such a proposal may be sponsored by the Governance Working Group. That sponsorship does not extend to authorship of the specification, in which the Governance Working Group holds no sections at all.